**Getting a validation report for a plugin marketplace from Go**

A plugin marketplace validation report, typed `*anthropic.BetaPluginMarketplaceValidationReport`, can be requested in two ways, and neither one involves a marketplace ID argument. For an archive, the request is a POST to /v1/organizations/plugin_marketplaces/validate_archive. For a repository, it is a POST to /v1/organizations/plugin_marketplaces/validate_repository. In Anthropic's Go SDK these are the beta methods `client.Beta.Organization.PluginMarketplaces.ValidateArchive` and `client.Beta.Organization.PluginMarketplaces.ValidateRepository`, in that order.

```go
client.Beta.Organization.PluginMarketplaces.ValidateArchive(ctx context.Context, params anthropic.BetaOrganizationPluginMarketplaceValidateArchiveParams) (*anthropic.BetaPluginMarketplaceValidationReport, error)
client.Beta.Organization.PluginMarketplaces.ValidateRepository(ctx context.Context, params anthropic.BetaOrganizationPluginMarketplaceValidateRepositoryParams) (*anthropic.BetaPluginMarketplaceValidationReport, error)
```